Linked billing (beta, Claude API) lets a customer's own Claude organization pay for usage in a developer's product, and it supports these models:

- Fable: `claude-fable-5`, `claude-fable-5-1`, `claude-fable-5-2`
- Mythos: `claude-mythos-5`, `claude-mythos-5-1`, `claude-mythos-5-2`, `claude-mythos-preview`
- Opus: `claude-opus-5`, `claude-opus-5-5`, `claude-opus-5-6`, `claude-opus-4-8`, `claude-opus-4-7`, `claude-opus-4-6`, `claude-opus-4-5-20251101`
- Sonnet: `claude-sonnet-5`, `claude-sonnet-5-5`, `claude-sonnet-5-6`, `claude-sonnet-4-6`
- Haiku: `claude-haiku-5-5`, `claude-haiku-4-5-20251001`

The list spans both 4-numbered and 5-numbered models.